**Async `SessionStart` hooks and repeated output**

An async `SessionStart` hook in Claude Code (a command hook on the `SessionStart` event with `"async": true`) runs every time the event fires. Its output is not always passed on, though. Claude Code skips it when the `additionalContext` and `systemMessage` text matches what Claude last received from that hook. The exception is when a synchronous `SessionStart` hook has added other text since then. Changed text is delivered, and so is the text from the hook's next run after a compaction or `/clear`. Versions before v2.1.295 added the same text again on every resume.